**Q: Background workflow runs in Claude Managed Agents should use version 2 of my migration agent and nothing else. Possible?**

Yes. Keep workflows enabled, turn off inline agents (the unsaved agents a workflow would otherwise define itself), and list a single entry with a pinned version:

```json
{
  "multiagent": {
    "type": "multiagent_20261001",
    "workflows": {
      "type": "enabled",
      "inline_agents": { "type": "disabled" },
      "predefined_agents": [
        { "type": "agent", "id": "agent_01Lm4cV8yQ2tNs7XbKdR5h", "version": 2 }
      ]
    }
  }
}
```

Substitute your agent's ID. Don't drop the entry, since disabling inline agents with an empty list returns a 400 error. This restricts workflows only. The `subagents` setting is separate and stays enabled by default, with its own inline agents on. Managed Agents is in beta (`managed-agents-2026-04-01`), and Amazon Bedrock doesn't offer `multiagent_20261001`.